**`GET /slack_channels` with both Slack IDs (Claude Tag API)**

Called with `slack_workspace_id` and `slack_channel_id`, the `GET /slack_channels` request looks up one Slack channel in the Claude Tag API, which is in beta for organizations on a Claude Enterprise plan. Both parameters take the IDs that Slack itself uses. The matching channel comes back in `data`, including its Claude Tag `id` (the one that starts with `slch_`). An empty `data` means the channel isn't set up.

```bash
curl \
  "https://api.anthropic.com/v1/organizations/claude_tag/slack_channels?slack_workspace_id=T01ABCD2EFG&slack_channel_id=C05HJKL6MNP" \
  -H "x-api-key: $ANTHROPIC_API_KEY" \
  -H "anthropic-version: 2026-10-21" \
  -H "anthropic-beta: experimental-claude-tag-2026-10-21"
```